Up to 12 months is the span of the long-range trends that a Levels user can look at from within Claude. Alongside those trends, the user can bring up daily stats, glucose readings, glucose spikes, Zones, check-ins, and meals and other Logs, which is the Levels term for logged entries. All of these views come through the Levels connector, listed in the Claude marketplace.